# Errors and retries in the Anthropic Ruby SDK

Two kinds of failure cause the Anthropic Ruby SDK to raise an exception: being unable to connect to the Claude API, and receiving an error response with a 4xx or 5xx status. In both cases the exception is a subclass of `Anthropic::Errors::APIError`. For connection problems, `Anthropic::Errors::APIConnectionError` and its subclass `APITimeoutError` have a `cause`, which holds the underlying exception and explains why the connection failed or timed out.

Some failures are retried automatically. The default allows up to two retries, for a total of three attempts, and it covers:

- connection errors
- timeouts
- 408 Request Timeout
- 409 Conflict
- 429 Too Many Requests
- 5xx server errors

Response headers can change this behavior. An `x-should-retry` header, with the value `true` or `false`, takes precedence over the status code in the decision to try again. The pause between attempts lasts as long as the `retry-after` header specifies; otherwise the SDK applies a short exponential backoff, meaning waits that grow from one attempt to the next.

The `max_retries` option, whose default is 2, controls the count. Passed to the client constructor, it applies to all requests, and a value of 0 turns retries off. Passed inside `request_options`, it applies to a single call.

```ruby
# All requests from this client: no retries
anthropic = Anthropic::Client.new(max_retries: 0)

# This request only: up to five retries
anthropic.messages.create(
  max_tokens: 1024,
  messages: [{role: "user", content: "Hello, Claude"}],
  model: :"claude-opus-5-6",
  request_options: {max_retries: 5}
)
```